**Does traffic to internal MCP servers need a forward proxy exclusion?**

It doesn't. In a Claude Enterprise MCP tunnel stack, nothing but connections to Anthropic goes through the network's forward proxy, which is why no `NO_PROXY` list is required. Should that forward proxy require credentials, favor a rule that admits the stack without them. One environment variable carries the address to the tunnel client and the setup component, and the address opens with `http://` even though the variable is called `HTTPS_PROXY`. Its sibling `HTTP_PROXY` is not set.